A quality tester at a recruiting firm is reviewing a new interview page before release. Her checklist has one open question: when a candidate navigates away and the video component is removed from the page, what should the code do to shut the call down?

The Zoom plugin, a partner-built plugin in Anthropic's knowledge-work-plugins repository, answers this in its framework-integrations guide for the Zoom Video SDK for web. As part of the lifecycle pattern common to all frameworks, cleanup on unmount (the removal of the component) takes two calls. The app first awaits `client.leave()` and then calls `ZoomVideo.destroyClient()`.

```typescript
// Cleanup on unmount
await client.leave();
ZoomVideo.destroyClient();
```

The guide's Vue 3 example shows where the calls go, with the client held in a ref:

```typescript
onUnmounted(async () => {
  if (client.value) {
    await client.value.leave();
    ZoomVideo.destroyClient();
  }
});
```

She can check the interview page for those two calls in that order.